**Q: The proposed admin list changed several times during our Centralized Management setup. How can I group Claude Compliance API events by which version of that list they belong to?**

Group them by `set_changed_at`. On the `parent_organization_centralized_management_setup_updated` activity in `GET /v1/compliance/activities`, this date-time field says when the proposed administrators last changed, as of that event. Events that share a value belong to the same version of the proposed administrators, so the timestamp works as a version key. A Python example, with `activities` as a list of these parsed events:

```python
from collections import defaultdict

versions = defaultdict(list)
for a in activities:
    versions[a.get("set_changed_at")].append(a)
```

The field is optional and nullable, so events without it collect under `None` and shouldn't be treated as one version.